The Billing page in the Claude Console, at `platform.claude.com/spending/billing`, is where an organization with no credits left can purchase credits or turn on auto-reload. For an organization linked to a Claude Max, Ultra, or Team plan, these are the ways to keep building once both the plan's monthly API credits and any purchased credits are gone. Without either action, Claude API requests stop until the next monthly credits arrive. The usage is never charged to the Claude plan.